**Q: My Claude Code Desktop task is set for 9am daily. It's 3pm. Do I have to wait until tomorrow to see whether it works?**

No. Open the **Code** tab, click **Scheduled** in the sidebar (**Routines** if your app uses the earlier name), and click the task to reach its detail page. **Run now** starts the task right away, without waiting for the next scheduled time. Doing this just after you create a local scheduled task also lets you watch for permission prompts and answer them. One exception: if the task's model requires usage credits on your plan, Desktop can skip runs, including **Run now**, until you switch the model or choose to continue with usage credits on that detail page.